**v0.129.0 and v1.74.0: when client-side compaction broke**

Two SDK version numbers mark the point at which the tool runner's client-side summarizing ceased to function, earlier than its removal in the releases for Claude API version `2026-10-21`. In Ruby SDK v1.74.0, a runner given the setting raised `ArgumentError`; the keyword was `compaction_control:`. In TypeScript SDK v0.129.0, the equivalent setting caused an `AnthropicError` to be thrown; that option was `compactionControl`. Code still carrying either one should adopt server-side compaction.